Submitting message batches through the API is not an option when Claude is reached through `bedrock-mantle`, since the Message Batches endpoint is unavailable in Claude in Amazon Bedrock. Four other API endpoints are absent in the same way: Models, Admin, Compliance, and Usage and Cost. A migration plan should treat all five as unsupported on `bedrock-mantle`.